Which Claude models let a language-learning app raise or lower how hard Claude works in the middle of a lesson without losing the cached chat? The app's developer mixes quick vocabulary drills with long essay feedback in one conversation and needs the answer before picking a model.

The Claude API feature is per-message effort: a `role: "system"` message with `content: []` and `output_config: {effort: ...}` that changes effort for later turns without invalidating the messages cache, as a top-level `effort` change would. It requires the beta `mid-conversation-output-config-2026-07-01`.

Support covers Claude Fable 5.2, Claude Mythos 5.2, Claude Fable 5.1, Claude Mythos 5.1, Claude Opus 5, Claude Opus 5.6, Claude Opus 5.5, Claude Sonnet 5.6, Claude Sonnet 5.5, and Claude Haiku 5.5 with thinking on. Availability also depends on the platform, so the developer confirms both the model and the platform.